**`client.messages.create` at the center of the manual zoom loop**

`client.messages.create` is the only API call in the Claude Cookbook's hand-written Python zoom-tool loop, and it runs on every pass. `ZOOM_TOOL` is the notebook's definition of the tool that crops and magnifies an image region.

```python
while True:
    response = client.messages.create(
        model=model, max_tokens=8192, tools=[ZOOM_TOOL], messages=messages
    )
```

Three checks follow each Messages API response, in a fixed order. First, the loop tests whether `stop_reason` is `pause_turn`. Second, it looks for `tool_use` blocks to execute. Third, it tests for a `max_tokens` cutoff that left no text. If none applies, it returns the final text.